The Anthropic account team is where a Claude organization finds out what it can change in Claude Tag Bundles. The question arises because some organizations can't add repositories, plugins, credentials, or domain entries to a Bundle with the Claude Tag API, which is in beta and available to Claude Enterprise organizations only. For them a removal carries a risk, since they might be unable to add back whatever they take out.